**Q: Everything else in the Java SDK seems to want a builder. Do I need a params object to archive a Managed Agents vault too?**

No builder is needed. Archiving a vault, the Claude Managed Agents object that holds MCP server credentials, is a single call in the beta API, and the argument is the vault's ID:

```java
client.beta().vaults().archive(vault.id());
```

In that line `vault` is the object returned by `client.beta().vaults().create(...)`, and its `id()` looks like `vlt_01ABC...`. If you saved that ID when the vault was created, pass the saved value instead. Note that the method is on `vaults()` directly. The nested `vaults().credentials()` path is where you create and update the individual credentials, and those calls do take params builders, `CredentialCreateParams` and `CredentialUpdateParams`.